The skill `amazon-ads-display-review` comes with Amazon Ads Optimizer – Automations.app, a Claude marketplace plugin containing 12 Amazon Ads skills. Per the plugin's listing, it reviews Amazon display campaigns from three angles: goal, audience and attribution. It also suggests optimization tests, which the listing calls "non-mutating", a term for actions that do not alter existing state.